**Q: The skill-creator's description optimization loop just finished. What's supposed to happen with the result?**

The last step, "Step 4: Apply the result", puts the winning description into the skill. The skill-creator skill, in Anthropic's anthropics/claude-plugins-official repository, runs a loop that tests candidate descriptions against sample queries and returns JSON containing a field called `best_description`. Claude is told to take that value and update the skill's SKILL.md frontmatter with it. The frontmatter is the block of metadata at the top of the file, and its description field is the primary thing that determines whether Claude invokes the skill. After making the edit, Claude shows the user the description before and after the change and reports the scores.